**The sanctioned boundary in logs**

The sanctioned boundary is the label that compaction should carry in the logs of a Claude API integration using preserved thinking. On models such as Claude Sonnet 5.5 and Claude Fable 5.2, each thinking block is checked against its prefix: the system prompt, the tools and the messages before it. An integration normally leaves that prefix alone. Compaction is the one point where it legitimately changes, and the logs should name it as such.